Dictation and Computer Use are two features that Linux users of Claude's desktop app do not get in the launch release, with Anthropic describing Computer Use as coming soon. What they do have from launch is Chat, Claude Cowork, and Claude Code. This feature set describes Claude Desktop for Linux, which is in beta.